A daycare owner is weighing three staffing plans for the fall: hire two more teachers, keep the current team, or reduce hours. A friend showed her how Claude charted a nonprofit's budget outcomes next to each other, and she assumed the trick only applied to grants and budgets.

The approach carries over. Asking Claude in chat to show scenarios side by side works on any multi-scenario question, including staffing plans and program expansion, or anything else where someone is weighing several futures and needs to see which one hurts. She can type her rough numbers directly into the prompt, describe the three plans, and use the words "side by side" so that Claude lays the plans out next to each other for comparison.